The Blender connector can be used to check dependencies before something in a Blender file is changed or deleted. Claude can list everything that uses a given object or material, including objects, node groups and Geometry Nodes setups. It can then say what would break if that item were removed. The connector requires Claude Desktop, with Blender running on the same machine.